Instructions can reach Claude through the content that a user supplies, such as text placed inside a file or words included in an episode. If an end customer can embed directions that way and Claude follows them, Claude Platform classifies the offering as promptable. A product that does nothing beyond summarizing the linked material is non-promptable. That is the dividing line for a document or podcast summarizer.